**Handle access checks on MCP servers with sign-in**

An access check on handles is required when people sign in to an MCP (Model Context Protocol) server with their own accounts. A handle is the ID that the server returns for a new record and that Claude passes back in later tool calls. The server should save who may use each handle. That list might hold only the record's creator, or it might cover everyone on a team. The server then refuses any request from a person who isn't on the list for that handle.